**Audit list: leftover variables on a shared machine that runs `ant`**

Before running the `ant` CLI on a build machine that other jobs have used, list the environment's `ANTHROPIC_` variables and judge each finding below. The list assumes you intend to authenticate through Workload Identity Federation (WIF), in which an identity provider's JWT is exchanged for a short-lived Anthropic token.

**Finding: a credential variable set to `""`.** Treat it as still present. An empty string can occupy the variable's position in the credential precedence chain. Remove the variable with `unset` instead of blanking it.

**Finding: a single `ANTHROPIC_GOOGLE_CLOUD_*` variable.** One is enough to matter. These variables, like the `--google-cloud-*` flags, supply the project, workspace ID and location for Claude Models on Google Cloud (Anthropic managed), and the CLI uses the settings when any one is set. They rank under the federation environment variables but over the active profile. A job that counts on the active profile would get its credential from Google Application Default Credentials instead.

**Finding: `ANTHROPIC_WORKSPACE_ID` with no profile in use.** The `ant` CLI does not hand this variable to the exchange unless there is a profile. Write `workspace_id` into a federation profile (a named configuration file) and set `ANTHROPIC_PROFILE` to that profile's name. A minted token is scoped to one workspace, so reaching a second workspace takes another exchange.

**Finding: `ANTHROPIC_API_KEY`, `ANTHROPIC_AUTH_TOKEN` or `ANTHROPIC_BASE_URL`.** The effect depends on how the profile is chosen. With the latest version of `ant`, API requests made with a `--profile` profile ignore all three. `ANTHROPIC_PROFILE` has no such exemption in the SDK's order, where the key and auth token variables rank above it.